# Dividing the work: who owns what on a self-hosted Claude Managed Agents server

Some duties on a self-hosted Claude Managed Agents server fall between teams. One way to assign four of them follows.

## The identity team: single sign-on

Single sign-on is optional and exists only on a self-hosted server. The server accepts tokens from the company's OpenID Connect identity provider and maps groups to roles, so this team manages the groups. It should also track who holds the server API key, since that key remains valid after single sign-on is set up.

## The secrets team: failed removals

If the server is connected to your own secret manager, the secrets of new vault credentials go there and not into the database. A successful archive or delete response doesn't prove that the secret was removed, because the request succeeds even when deletion in the secret manager fails. This team searches the server's log for a failed removal that names the credential's ID and deletes that secret by hand.

## The server operators: dynamic workflows

Dynamic workflows, which are in beta, run agents' scripts inside the server. They are on by default, so doing nothing leaves them enabled. The people who run the server should make an explicit choice about keeping them.

## The agent developers: scheduled deployments

Scheduled deployments carry extra limits on a self-hosted server. Not everything is available to a scheduled deployment, and a run can be late or skipped. A developer who schedules a nightly dependency report checks what the deployment can use and learns the conditions for late and skipped runs before others rely on the report.